**Reading or replacing the IP allowlist from Go, and related additions**

An administrator who needs to read the IP allowlist or replace it from Go code gained that support on 2026-12-09. The same date matters to anyone working with a Claude Tag Bundle's repositories or plugins, or with Connectors, Connector Requests and Connector Request Blocks in the Admin API. Each of these capabilities arrived in version 2.20.0 of anthropic-sdk-go, the Anthropic Go SDK.